# Enabling a Claude Code plugin versus installing it

Claude Code treats two questions about a plugin separately: whether settings turn it on, and whether a copy of it is installed on your machine.

**Turning a plugin on or off.** Several settings files can hold a `true` or `false` for the same plugin id, and the source with higher precedence wins. Three of those files rank like this, highest first:

1. `.claude/settings.local.json`
2. `.claude/settings.json`, the project settings of a repository
3. `~/.claude/settings.json`, your user settings

A `false` in your user settings therefore loses to a `true` in the project settings. When that happens, the plugin's row in `claude plugin list` or `/plugin` reads `Disabled in ~/.claude/settings.json but still loads`, followed by the source that won, such as `— project settings enable it, which overrides your user setting`. Other higher-precedence sources can be named there too. To opt out of a project-enabled plugin on your own machine, write the `false` for its id in `.claude/settings.local.json`, which outranks the project file.

**Getting the plugin onto a machine.** A repository's `.claude/settings.json` can enable a plugin for every person who opens that repository, but enabling installs nothing. If the plugin comes from an external source, a GitHub repository or an npm package for example, Claude Code holds off on downloading it until you install it yourself:

```shell
claude plugin install <name>@<marketplace> --scope project
```

Pre-installation is a different mechanism. An organization that puts plugins on its users' machines ahead of time does that through managed settings, and a repository's project settings don't do that job.